**Adding and removing supervisors on a Zoom Contact Center queue**

To take one supervisor off a queue, a Zoom Contact Center API client sends DELETE to `/contact_center/queues/{queueId}/supervisors/{userId}`, which is the operation `deleteQueueSupervisor`. Assigning supervisors drops the user ID from the path: POST `/contact_center/queues/{queueId}/supervisors` is `assignQueueSupervisors`. Viewing the current supervisors is a GET on that shorter path, known as `getQueueSupervisors`. The Zoom plugin's Contact Center reference in anthropics/knowledge-work-plugins files these calls under its Queues tag.